**Do Claude Code tokens work outside the proxy?**

Not all tokens in a proxy setup behave alike: some also work with no proxy involved. The default, however, is a token usable only through an Agent Proxy for its environment. Such tokens are what a runner (a pod, VM, or container that registers with Anthropic) and the Claude Code sessions it takes hold by default in a self-hosted Agent Proxy setup.